**Aren't XML tags overkill for an LLM? I figured Claude would work out what's background and what's an order from the wording alone.**

They earn their place once a prompt gets complex. When instructions, context, examples and variable inputs share one prompt, XML tags let Claude parse it unambiguously. Giving each type of content its own tag reduces misinterpretation on current Claude models (Claude 4.6 and later, Claude Haiku 4.5). A small illustration:

```xml
<instructions>
Write a two-sentence reply to the customer message.
</instructions>
<context>
We sell refurbished bicycles online.
</context>
<input>
{{CUSTOMER_MESSAGE}}
</input>
```

Here `<instructions>` holds the task, `<context>` holds the background, and `<input>` holds the part that changes on every request, so Claude doesn't have to infer those boundaries from phrasing.